Last night's job at a podcast network took longer and cost more than the developer expected. An agent had gone through hundreds of episode transcripts in stages to produce topic indexes. Her first impulse is to rewrite the system prompt, remove a tool and run everything again.

She should read something first. The job is a dynamic workflow run in Claude Managed Agents, where an agent runs many agents in phases in the background, enabled with `workflows: {type: "enabled"}` inside a `multiagent` configuration of type `multiagent_20261001`. The agent writes the workflow itself, so the plan that ran is not one she authored.

To make a workflow run cheaper, faster or better, read the workflow the agent wrote before changing anything. Her later edits to the prompt or tools can then respond to the plan that actually ran.